**Pushing or publishing Cowork work from your own computer**

Pushing or publishing from your own computer is the route to take when a Cowork task blocks uploads to GitHub or package registries. Ask Claude to make the changes in a folder you connected to the task. Next, open a terminal on your computer and go to that folder. Review the changes, then commit and push them or run the publish command yourself. Uploads aren't blocked when **Which sites to allow** is **Any website**, when **Domain allowlist** is **All domains**, or when your organization deploys Claude Desktop with its own model provider.